**Getting a proven size-chart agent onto the team in PHP**

An online shoe store runs on PHP and has an agent, refined over months, that converts size charts between regions. When the main agent launches a big catalog import with many helper agents, the developer wants that converter to be one of them.

In Claude Managed Agents (beta), such an import is a workflow run, the execution of a program that the agent writes to run other agents. An agent in a run can be one of two kinds. An inline agent is defined by the program itself. A predefined agent is one the developer lists under the `workflows` setting of the `multiagent` block.

The list is named `predefined_agents`, and in PHP and Java it is spelled `predefinedAgents`. C# and Go use `PredefinedAgents` under `Workflows`. Once the converter is listed there, workflow programs can run it alongside any inline agents they define.